**New rules halfway through a chat**

A writing assistant has been drafting with a user for a while when the user switches on a "formal tone" option. Regenerating the system prompt with the new rule looks simple, but on a Claude model with preserved thinking it invalidates all the thinking blocks that follow the system prompt, and a 400 error from the Claude API is possible. Keep the system prompt as it was and send the tone rule as a mid-conversation system message, which is a system message placed partway through the conversation.